Working on a computer and outside a browser does not by itself mean that a person has the closed Claude Science desktop app. If they reached Claude Science through a chat inside the Claude desktop app, which is how Claude is used as an app on a computer, they have the current Claude Science. The two desktop apps are separate from each other.